**Claude and work tools: before, at and after the MCP Apps launch**

**Before January 26, 2026.** Claude was already able to connect to a user's tools and to take actions on that user's behalf.

**January 26, 2026.** Anthropic introduced MCP Apps in Claude. MCP Apps is an extension to the Model Context Protocol, and it makes connected tools show up as interactive connectors right in the conversation. Anthropic gave the purpose as letting users "see what's happening and collaborate in real time." Three of the tools it listed show what that means in practice:

- *Asana* takes a chat and turns it into projects, tasks and timelines that a team can see and execute in Asana. Project timelines can be both built and updated from within Claude.
- *Figma* responds to a prompt by turning text and images into visual diagrams in FigJam, including flow charts and Gantt charts.
- *Hex* answers data questions, and its answers come complete with interactive charts, tables and citations.

**Announced as coming soon.** Anthropic's January 26 announcement also named a Salesforce connector that had not yet arrived. It was described as bringing enterprise context to Claude with Agentforce 360. The stated goal was for teams to reason, collaborate and act from a single, connected interface. Anthropic gave no release date for it in that announcement.